Python code that gives Claude a token allowance for its agentic loop goes through the SDK's beta methods under `client.beta.messages`, for instance `client.beta.messages.stream`. Two arguments matter. `betas` carries the required beta header, and `output_config` holds the allowance itself:

```python
client = anthropic.Anthropic()

with client.beta.messages.stream(
    model="claude-sonnet-5-6",
    max_tokens=128000,
    messages=[{"role": "user", "content": "List the failing tests and explain each one."}],
    betas=["task-budgets-2026-03-13"],
    output_config={"task_budget": {"type": "tokens", "total": 100000}},
) as stream:
    response = stream.get_final_message()
```

The nested field is named `task_budget`, and it belongs to the Claude API's beta task budgets feature.